**"These settings did not load" in a `claude -p` run**

"These settings did not load" opens the stderr list that Claude Code prints, with the default `text` output format, for settings that failed as a whole in a `claude -p` run. Nothing in them is in effect, including hooks, permission rules and sandbox settings, though environment variables they already set can stay. A second list, "These settings entries were skipped", is milder: the rest of each settings source remains in effect. Fix each problem and start Claude Code again. Settings sent with `applyFlagSettings`, shown as SDK inline settings, are sent again instead.